A sysadmin approved only two servers for Claude Desktop, then saw a developer's login on a third. He suspects that the restriction failed to deploy.

It may be working as designed. The `sshHostAllowlist` key in Claude Code's managed settings governs which hosts Desktop connects to, for users who sign in with a Claude account. Users can still reach another host, for example in these ways:

- The Claude Code CLI and IDE extensions don't read the key.
- The key doesn't restrict `ssh` commands that Claude runs through the Bash tool during a session.
- Allowing a name also allows whatever the `ProxyCommand` setting in that name's `Host` entry, in the user's SSH config, connects to.

If the third server must be unreachable, he needs his organization's network or zero-trust controls alongside the allowlist.